"I asked for the code on my phone, but I'm not sure it went through," an employee tells Omar at the service desk. Omar wants to see how far she got before he asks her to try again.

The Compliance API activity feed records phone verification as two separate steps. `phone_code_sent` means that a user requested a phone verification code. `phone_code_verified` means that a user successfully verified their phone code.

```
GET /v1/compliance/activities?activity_types[]=phone_code_sent&activity_types[]=phone_code_verified
```

Both activities carry an `actor` and an optional `created_at`, so Omar can line up the request with the verification. A `phone_code_sent` activity shows only the request, while `phone_code_verified` confirms success. The `activity_types[]` filter cannot be combined with `exclude_activity_types[]`, and he should keep paging until `has_more` is `false`.